**Q: To show the agent what an id looks like, I usually paste one from our live data into the tool description. Does the single-agent-loop-kit template go along with that?**

It warns against it. The tool spec template in Anthropic's single-agent-loop-kit, `skill/templates/tool_spec.md`, says: "Do not use a real id as an example here or in the inputs. The agent can quote it to a user. Describe the format instead".

The rule applies in two places, the description the agent sees and the tool's inputs. The stated reason is that an id given as an example is text the agent can repeat to a user. Replace the pasted id with a description of the id's format, both in the tool description and in the inputs table, which has Name, Type and Notes columns.